**Q: I'm new to plugins. My Claude Code plugin needs to run a script that lives in the user's repo, not in the plugin itself. How do I point at it?**

Reference `${CLAUDE_PROJECT_DIR}`, the path variable that resolves to the project root. It exists for project-local scripts and config files. A shell-form hook command could look like this, with double quotes so a path containing spaces stays one word:

```json
{
  "type": "command",
  "command": "\"${CLAUDE_PROJECT_DIR}\"/scripts/check.sh"
}
```

Two sibling variables cover other locations: `${CLAUDE_PLUGIN_ROOT}` is the plugin's installed version, for files bundled with it, and `${CLAUDE_PLUGIN_DATA}` is the directory kept across plugin updates.